**How do I switch a Go client from the AWS credential chain to a bearer token?**

*Our Go code calls Claude on Amazon Bedrock's `bedrock-runtime` endpoint through `bedrock.WithLoadDefaultConfig`. We now have a Bedrock bearer token and want to set it in code. What changes?*

Build an `aws.Config` yourself and hand it to the Anthropic Go SDK with `bedrock.WithConfig`. Set `Region`, then wrap the token with `bedrock.NewStaticBearerTokenProvider` and assign the result to `BearerAuthTokenProvider`.

```go
import (
	"github.com/anthropics/anthropic-sdk-go"
	"github.com/anthropics/anthropic-sdk-go/bedrock"
	"github.com/aws/aws-sdk-go-v2/aws"
)
// ...
	cfg := aws.Config{
		Region:                  "us-west-2",
		BearerAuthTokenProvider: bedrock.NewStaticBearerTokenProvider("your-bearer-token"),
	}
	client := anthropic.NewClient(
		bedrock.WithConfig(cfg),
	)
```

Note where each piece comes from. The `aws.Config` type needs the `github.com/aws/aws-sdk-go-v2/aws` import, while the token provider and `WithConfig` come from `github.com/anthropics/anthropic-sdk-go/bedrock`. Requests still go through `client.Messages.New`, and the token stands in for AWS credentials.